To keep official material apart from untested ideas, the launch-your-agent skill for Claude Managed Agents (CMA) divides its reference examples in two. Cookbooks, production deployments and agent archetypes fill §1 through §3, and each of them must trace back to something Anthropic published officially. Ideas that the authors have not validated are confined to a backlog in §5. Where live sources disagree with this collection, which was gathered on 2026-06-14, the live ones take precedence. The file that holds all of this is the example bank, `references/examples-bank.md`, in the GitHub repository anthropics/launch-your-agent.